Candidate models for a latency change on the Claude API come from above the current Claude model as well as below it. The case for going smaller is that a smaller model usually has a shorter time to first token (TTFT), the wait before the first token arrives, and a higher output speed. The case for going larger is that a more capable model sometimes finishes a task in fewer turns. A larger model costs money, and what it adds per task counts against the application's cost limit.